**Q: Allowed conclusions on flagged messages in the Claude beta Compliance API?**

There are two. The Claude platform's beta Compliance API expresses a conclusion on flagged messages with the type `BetaComplianceReviewDetermination`, whose values are strings:

- `"violation"` means that the messages violated a policy.
- `"no_violation"` means that the messages violated no policy.

The type lists no third value. You meet it in the `determination` field of `BetaComplianceReviewVerdictParam`, the object that carries your conclusion on one message of a review case, where it records whether you found that this particular message broke a policy.